**Keeping the sandbox for Code sessions in Claude Desktop**

Claude Desktop hands settings to the sessions that it starts, and the sandbox for Code sessions is among them. Claude Code can drop all of these on a computer that runs Claude Desktop on the organization's provider and names the Enterprise Admin Console organization in `allowedAdminConsoleOrgUUIDs`. One more entry in that computer's managed settings prevents the loss: `parentSettingsBehavior` with the value `"merge"`.

```json
{
  "parentSettingsBehavior": "merge"
}
```